**I'm new to the Claude Code GitHub Action and was reading its beta roadmap. There's a crossed-out line about seeing CI results. What was that supposed to let Claude do?**

That line is "Ability to see GitHub Action CI results", one of two items struck through in the roadmap to `v1.0` kept in Anthropic's anthropics/claude-code-action repository. CI stands for continuous integration, the automated checks that run against a pull request (PR). The item was meant to let Claude look at CI failures and then update the PR to fix them. The roadmap names test failures and lint errors as examples of such problems and adds "and the like", so those two were illustrations and not a complete list.